**Q: I assumed the gateway checks the mirrored MCP headers, so my server can ignore them and just read the JSON body. Is that right?**

That assumption is wrong under SEP-2243, the MCP proposal created 2026-02-04 that copies JSON-RPC fields into HTTP headers for the Streamable HTTP transport. Any server that processes the message body, as opposed to simply forwarding it, MUST validate that header values match the corresponding values in the body. A Base64-encoded value, written as `=?base64?{Base64EncodedValue}?=`, is decoded before the comparison. If any validation fails, the server MUST reject the request with HTTP status `400 Bad Request`.

The check matters because a gateway might route on the header while your server executes on the body. SEP-2243 is Final and preserved as a historical record, and the current MCP specification is authoritative.